**Q: I've already wrapped two LlamaIndex query engines as tools. What's the constructor call and the import paths for the router in the Claude Cookbook example?**

The Claude Cookbook RouterQueryEngine notebook (March 1, 2024) passes a selector, the component that chooses a tool, plus the list of tools. In Python, with `summary_tool` and `vector_tool` being your two `QueryEngineTool` objects:

```python
from llama_index.core.query_engine.router_query_engine import RouterQueryEngine
from llama_index.core.selectors.llm_selectors import LLMSingleSelector

query_engine = RouterQueryEngine(
    selector=LLMSingleSelector.from_defaults(),
    query_engine_tools=[
        summary_tool,
        vector_tool,
    ],
)
```

The selector is `LLMSingleSelector`, built with `from_defaults()` and no arguments, and the tools go in the `query_engine_tools` list.